**Keeping developers' managed Claude Code plugins current**

After an organization on a Team or Enterprise plan installs its plugin on developers' machines through Claude Code managed settings (server-managed settings, an MDM policy, or a `managed-settings.json` file), later releases need a way to follow. Claude Code handles this by refreshing the marketplace, the repository listing the plugin, and updating whatever plugins came from it. That behavior depends on one condition: auto-update must be on for the marketplace in question.